**Computer use toolset: where the breakpoint lands**

For the computer use toolset on the Claude API, a prompt cache breakpoint is set by putting `cache_control` on the toolset entry. The breakpoint takes its position after the toolset's definition.

```json
"cache_control": { "type": "ephemeral" }
```

That field is not accepted within a member's `configs` entry, since all members of the toolset load as one definition. The placement follows the same rule as `mcp_toolset`, where the marker also goes on the entry itself.